A longtime participant in one of the early, informal Model Context Protocol (MCP) Discord groups returns after a break. Seeing new terminology everywhere, she asks whether her group was meant to be torn down and rebuilt, and where the new model came from.

No rebuild was intended. SEP-1302, created 2025-08-05 and preserved as a Final historical record, formalized MCP Working Groups (solutions) and Interest Groups (problems). Its design drew on experience with the informal Community Working Groups in the CWG Discord and with the Steering Committee Working Groups. It also cites W3C's Working Groups and Interest Groups as precedent.

The migration path for existing CWG and Steering groups was only a matter of sorting each one into "working" or "interest". The proposal avoided changing anything that was already working within a group's structure.